Adaptive thinking is always on in Claude Opus 5.5 (`claude-opus-5-5`), and it cannot be disabled. At the September 22, 2026 launch, both of these settings returned a 400 error:

```
thinking: {"type": "disabled"}
thinking: {"type": "enabled", ...}
```

A correct request to Claude Opus 5.5 omits the `thinking` field and uses the effort parameter to control how deeply the model thinks.